**I assumed that `allowed-tools` in a skill grants those tools as soon as the skill loads. Does that hold for skills served by an MCP server?**

No. Hosts using the MCP Skills extension (`io.modelcontextprotocol/skills`) MUST treat skill content as untrusted input. A permission grant such as `allowed-tools` requires explicit per-skill user approval, so its presence in a skill doesn't grant anything by itself.

The same rule covers host-side code execution: before the host runs code for an MCP-served skill, the user has to approve it explicitly for that skill. Approval given to one skill doesn't extend to another. Passing verification doesn't replace approval either, since digests only show that files are consistent with the server's manifest.